**To make it look as if Claude itself produced a file earlier in the chat, I put a `document` block in an assistant turn. Fine on API version `2026-10-21`?**

No. Claude API version `2026-10-21` rejects any request that has a `document` content block placed directly in a message whose role is `assistant`. The response is a 400 `invalid_request_error`, a validation failure that isn't retryable, so the request keeps failing until the message is changed. Go through the `messages` array you send and remove `document` blocks from that position in `assistant` messages. The same version has other validation rules to check while you're there: it refuses a `text` block with non-empty `citations` in a `user` message, and any `temperature`, `top_p` or `top_k`.